Current research for the applicable jurisdiction is where each test formulation, statutory citation, threshold and carve-out has to come from when Claude classifies a proposed worker as an employee, independent contractor, temp or vendor. That requirement is written into worker-classification, a skill of the employment-legal plugin in Anthropic's claude-for-legal GitHub repository, which describes itself as teaching a pattern of reasoning rather than stating what the law is.